Web search totals for November 17, 2026 (UTC) onward may be larger when pulled again from the Claude Enterprise Analytics API, while totals for prior days keep the old counting. The increase comes from a fix that adds searches previously left out, most of them from Chat and Cowork unified. The affected value sits in the List User Activity endpoint, in the top-level field `web_search_count`.